**From Claude Code to Claude Cowork: one kind of artifact**

The kind of artifact that launched first in Claude Code is also the kind that people get elsewhere in Claude, and Anthropic says that Claude Cowork now produces it as well. A person who knows these artifacts from Claude Code will be working with the same type when making one in Cowork. Anthropic's claude.com changelog calls them standard artifacts.